How a business's visibility moves over time is the subject of trend reports, which Claude can list with `listLocalFalconTrendReports` and fetch with `getLocalFalconTrendReport`. The same connection also supports researching competitors in order to identify strategic opportunities. Trend tracking and competitor research are both capabilities of the Local Falcon MCP server, available as a plugin in the Claude marketplace.